An accounts-payable specialist has been asked what guardrails a purchasing agent should follow on large orders, busy ordering days and duplicates. He looks for a written example to start from.

The compliance rules in the reorder-policy skill of StockPilot, Anthropic's example inventory agent from a Code with Claude 2026 workshop, give three. Any single purchase order (PO) over $10,000 needs a one-line rationale included with it, so that ops can copy the line into the ERP, the company's business records system. If Claude places more than five POs in one task, it is told to end with a one-line total of committed spend; exactly five does not trigger this. Finally, it must not place a second PO for a SKU that already has an open PO covering the need.